**Which chain do spArxx.io timestamps land on, and do I have to trust the company to verify one later?**

Every timestamp from spArxx.io, the blockchain timestamping connector in the Claude marketplace, anchors to the Polygon blockchain. On the question of trust, spArxx.io says each timestamp is "independently verifiable forever after," with no trust in spArxx.io required beyond the public chain itself. By the company's account, then, checking a timestamp later depends on the public Polygon chain. Verifying blockchain anchors is also among the things the connector lets Claude or another MCP-enabled AI agent do during a conversation, MCP being the open standard Claude uses for tool access.